# The delivery model of Claude Managed Agents webhooks

Claude Managed Agents, in beta on the Claude API and Claude Platform on AWS, can notify an HTTPS endpoint when a resource such as a session changes state. An *event* is one such notification, and a *delivery attempt* is one try at sending it to one endpoint. Four properties of delivery shape how a receiver must be written.

**Attempts are limited.** For each endpoint and event, Anthropic tries at most three times in total. Between attempts it waits with jittered exponential backoff of 5 to 120 seconds. A response that triggers auto-disable, such as a `3xx`, gets no retry.

**An event can arrive more than once.** All attempts for one event carry the same top-level `event.id`, and the `webhook-id` header holds that same value. Because the identifier is unique per event and not per delivery, a receiver that meets an `event.id` it has already handled is looking at a retry and can discard it.

**An event can fail to arrive at all.** When the last attempt fails, Anthropic drops the event. Nothing is queued for later, and no signal reports the loss. Webhooks are therefore not a durable log, and an application that has to observe every transition reconciles by listing or fetching the resource through the API.

**Events can arrive out of order.** A `session.status_idled` event may reach the endpoint before a `session.outcome_evaluation_ended` event whose outcome was produced first. In the same way, `.deleted` can precede `.archived` for one resource. The receiver should take its state from the resource it fetches with a `GET` call, and it should draw no conclusions from the sequence of arrivals.